The Mapbox plugin is an entry in the Claude plugin marketplace on claude.com, and its listed maker is Mapbox. It supplies two kinds of components: Mapbox skills and MCP servers. Both are meant for building location-aware applications with AI, which is the purpose Mapbox gives for the plugin in its marketplace description.